On a freshly provisioned laptop, an intern working on a plant-nursery stock assistant runs the app with no `ANTHROPIC_PROFILE` variable set. He asks which saved Anthropic settings it will pick.

Saved settings live in profiles, named configuration files shared by the Claude SDK and the `ant` CLI. With `ANTHROPIC_PROFILE` unset, the active profile's name is read from `<config_dir>/active_config`, a one-line file in the configuration directory. The last resort is the literal name `default`.

Two commands write that file. `ant profile activate <name>` does so, and `ant auth login` does so when it names a profile or when the file doesn't exist yet. On this new laptop, a first `ant auth login` creates it.

The active profile is the last credential source in the SDK's order. A constructor argument, `ANTHROPIC_API_KEY`, `ANTHROPIC_AUTH_TOKEN` or a complete set of federation environment variables is used ahead of it.